The `breaking-changes` CI job of the Anthropic Terraform provider plans the base branch's state under the head, the pull request's version. A missing state upgrader therefore shows as `rejected` at the `live` stage, with an error about reading or upgrading state. The job also gives the head the base's configurations, so a changed type, shape or name is reported however good the migration is. REVIEW.md tells reviewers to match every finding to the declared change by resource type and path and to report any that is left over. Evidence that a migration works is what the pull request shows, not this job.